**Where a `BetaManagedAgentsSession` comes from**

In the Claude API, a Managed Agents `session` is represented by an object of type `BetaManagedAgentsSession`. To obtain this object for a particular session, a client supplies one string in the URL path, the `session_id`. No other path parameter is involved. The beta endpoint that accepts this string and hands back the object is Get Session, at `GET /v1/sessions/{session_id}`.